**Reading hotel reviews side by side**

A travel site summarizes guest reviews for sixty hotels, one after another, and every summary lands back in the main agent's conversation before a final ranking is made. The developer wants the reading done in parallel and the summaries handed straight to a ranking step.

Dynamic workflows in Claude Managed Agents (beta) lets the agent write a workflow, a program that runs other agents. The program can run many agents at the same time, which is called fanning out, so many hotels are read at once. Each agent's result goes to the program, not to the agent that the session runs. The program can pass those results on to another agent, here the one that ranks the hotels. It also determines which agents run next and writes their prompts.